# Test plan: photo questions in a home repair app

**Feature under test.** A user photographs a broken fixture and asks how to mend it. The Swift app sends the photo and question through Claude for Foundation Models, which connects Apple's `LanguageModelSession` to the Claude API. The package is in beta and runs on the OS 27 betas.

**Precondition.** The selected `ClaudeModel` has image input among its capabilities, which is what makes it declare the framework's vision capability. The app supplies photos with the framework's standard session API and contains no conversion code, since the package produces the Claude API's image format.

| Case | Condition | What the app receives | Expected behavior |
| --- | --- | --- | --- |
| 1 | Request exceeds the API's size limit (HTTP 413) | `LanguageModelError.contextSizeExceeded` | Ask for fewer photos |
| 2 | Invalid request whose message includes the word `context` | `LanguageModelError.contextSizeExceeded` | Ask the user to shorten the request |
| 3 | Usual prompt-too-long error | An error type that the package keeps non-public | General `catch` shows `localizedDescription` |
| 4 | Rate limit (HTTP 429) | `LanguageModelError.rateLimited` | Show a retry button |
| 5 | Overloaded (HTTP 529) | `LanguageModelError.rateLimited` | Same as case 4 |

**Note on case 3.** The name `.contextSizeExceeded` suggests that it covers any oversized prompt, yet only cases 1 and 2 map to it. A build that handles long input solely through that case fails this test.

**Note on cases 4 and 5.** Two status codes share one error case, so a single handler serves both. Retry is this app's choice among three common ones. The others are to queue the request or to run that turn on `SystemLanguageModel`, Apple's on-device model.